**Where Claude Code telemetry ends up when sent through a gateway**

The place to look when deciding where relayed Claude Code telemetry lands is the OpenTelemetry collector, specifically its exporter configuration, which alone determines the outcome. The relay in front of the collector holds no copy, builds no aggregates, and does no buffering: it passes clients' OTLP traffic along verbatim. That relay is Claude apps gateway, and the collector it sends to is whichever destination is listed under `telemetry.forward_to`.